Merging classic and new project rows from the Claude Enterprise Analytics API means handling two differences in the data. Classic rows have IDs prefixed `claude_proj_` and report `distinct_conversation_count`, while rows for the new projects experience have IDs prefixed `chan_` and report `distinct_session_count`. Requests carry over more easily, since both endpoints accept the same query parameters, although a `project_id` filter must hold `chan_` IDs when sent to `/v1/organizations/analytics/projects`.